A nonprofit can have an AI-trained, early-career person join it for a year of full-time, in-person work on real projects, with the placement fully funded. That person is called a fellow, the placement is a 12-month fellowship, and the Anthropic program that arranges it for mission-driven organizations is named Claude Corps.